Seasonal storefronts come and go at a gift-basket company, each with its own shopping assistant and workspace on Claude Platform on AWS. When a storefront closes, a cleanup job should stop its telemetry from being exported. The job works for one export target and not for another that covers everything except a short list.

The difference is the telemetry destination's **Workspaces** option. `AddTelemetryDestinationWorkspace` and `RemoveTelemetryDestinationWorkspace` apply to the workspace in the route, and only on a destination set to **Selected**:

```text
POST   /v1/organizations/telemetry_destinations/{id}/workspaces/{workspace_id}
DELETE /v1/organizations/telemetry_destinations/{id}/workspaces/{workspace_id}
```

`POST` adds the workspace and `DELETE` removes it. The second destination uses an **All except** list, and changing that list takes `UpdateAccountTelemetryDestination` (`POST /v1/organizations/telemetry_destinations/{id}`). That action is account-scoped, needs `Resource: "*"`, and belongs only with principals trusted with the whole organization's telemetry.